**Who writes the `name` of a workflow run**

`name` and `description` in a `workflow_run.created` event of Claude Managed Agents (beta) are model-written text, both for the workflow run (an execution of an agent-written program) and for each of its phases, the run's named stages. Because the model composes them, they can reuse words from the request you sent. The run's `name` has a second possible origin: the server can assign it.